**Questions and answers: tracking and managing participants in the Zoom Meeting SDK for Web**

The answers below come from the zoom-meeting-sdk-web skill of the partner-built Zoom plugin in Anthropic's knowledge-work-plugins repository. The SDK has a full-page Client View, used through `ZoomMtg`, and an embeddable Component View, used through `client`.

*How does a Client View app find out who the current user is?* It passes a `success` callback and reads `res.result.currentUser`.

```javascript
ZoomMtg.getCurrentUser({
  success: (res) => console.log(res.result.currentUser)
});
```

*Which Client View method gets all attendees?* The method is `ZoomMtg.getAttendeeslist({})`, spelled with a lowercase "l" in "list".

*What can a host do to a participant in Client View?* The skill names four host controls. `ZoomMtg.makeHost({ userId })` makes someone the host, and `ZoomMtg.makeCoHost` makes someone a co-host. `ZoomMtg.expel({ userId })` removes a participant, and `ZoomMtg.putOnHold` called with `bHold: true` puts one on hold.

*How do leaving and ending differ in Client View?* Leaving is `ZoomMtg.leaveMeeting({})`, and ending the meeting is `ZoomMtg.endMeeting({})`.

*How does a Component View app hear about participant changes?* It subscribes with `client.on(event, handler)` to 'user-added', 'user-removed' or 'user-updated'. Further events are 'active-speaker', 'video-active-change' and 'connection-change', whose `payload.state` holds one of 'Connecting', 'Connected', 'Reconnecting' or 'Closed'.

```javascript
client.on('user-added', (payload) => {
  console.log('Users added:', payload);
});
```

*How is a Component View subscription cancelled?* The app calls `client.off(event, handler)`.